**Is "archive" just the SDK's polite name for deleting a memory store? And if it's softer, I can flip it back later, right?**

Neither assumption holds. Claude Managed Agents has two separate operations for retiring a memory store, each with its own endpoint:

```http
DELETE /v1/memory_stores/{memory_store_id}
POST /v1/memory_stores/{memory_store_id}/archive
```

The first is DeleteMemoryStore and the second is ArchiveMemoryStore. Both belong to the beta that uses the header `agent-memory-2026-07-22`.

Archiving is a one-way step, since no unarchive operation exists. After it, the store can't be written to or attached to new sessions, although reads, deletes and redaction through the API still work. Archive a store only when no future session needs to attach it.